A security engineer at a logistics company is asked what must be in place before AI agents start rewriting an old internal system. Anthropic's article "How to prepare for AI-driven code modernization projects" (September 23, 2026, by Jonah Ezekiel and Lexie Tonelli) lists five security and compliance prerequisites. Claude Code needs a model access path approved for source code. The agentic workflow gets least-privilege access: it writes only to modernization branches and holds no production credentials. Secrets and PII are scrubbed or masked from the modernization branch. Every change is traceable, with its PR linked to an agent transcript and to evidence for the certificate, the set of conditions a change must meet to count as correct. New dependencies get license and vulnerability checks. Because approving teams often have their own backlog or approval process, the authors advise opening these conversations as soon as the requirements are identified.